**Prompt engineering**

Prompt engineering is a set of best practices for writing and improving the prompts sent to Claude. The practices serve two aims: helping Claude understand exactly what the developer is asking for, and conveying how the developer wants it to respond. It works as a toolkit for the craft of prompt writing, and it is distinct from prompt evaluation, which measures how effective a prompt is.